**Two workspaces, one organization, different interim retention**

Picture an organization with a Legacy Zero Data Retention (ZDR) arrangement that turns on the Enterprise Frontier Safeguards beta for two Claude Platform workspaces. One is brand new, so its Sealed Safety Data (encrypted prompts, responses and model reasoning) might reach Anthropic-managed storage until the bucket selection takes effect. The other already existed and has never had a bucket. For it, Anthropic's retention stays within what Legacy ZDR allowed until the selection takes effect, because an existing workspace on **Legacy ZDR** getting its first bucket is an exception.